# Troubleshooting: I disabled my customer-managed key on Claude Platform

A customer-managed key (CMEK) is the encryption key that you hold and attach to a workspace. It is available through Enterprise Frontier Safeguards (in beta) and other access routes. These entries cover results that can look wrong after revoking or disabling it.

**Requests are still succeeding.** Check how much time has passed. On Claude Platform, failures begin up to an hour after the key is revoked or disabled. Anthropic's ability to decrypt protected data ends within about an hour of disabling.

**More than an hour has passed, and the key was attached recently.** The one-hour behavior applies once the key has taken effect. A key attached to a workspace that was already serving traffic can take up to a day to get there, which is why attaching before traffic starts is advised.

**The data still exists.** This is expected. Neither revoking nor disabling removes data, and reads that already occurred stand. A small set of records is also kept outside the key.

**What about Transcripts and Safety Cases in my bucket?** With customer-owned storage, these two data types are encrypted by the bucket's key alone. The customer-managed key isn't applied to them.

**The bucket's key is still active. Can Anthropic decrypt Sealed Safety Data?** Not after the customer-managed key stops working. Anthropic encrypted that content under the customer-managed key before writing it, and the storage service's encryption under the bucket's key is a second layer on top.

**I deleted the key instead of disabling it.** Deletion has no undo.